**Briefing: the IONOS Cloud MCP plugin**

IONOS Cloud MCP is a plugin listed in the Claude marketplace. Its listing, at https://claude.com/marketplace/plugins/ionoscloud-mcp, describes its purpose in one line: "Inspect and manage IONOS CLOUD infrastructure via MCP".

That description has three parts:

- **The actions.** Two verbs are given, inspect and manage, so the plugin is presented as a way both to look at infrastructure and to administer it.
- **The target.** The infrastructure in question is IONOS CLOUD infrastructure.
- **The route.** The inspecting and managing take place via MCP, the term that also ends the plugin's name.

Under the heading "What's included", the marketplace listing shows the contents of IONOS Cloud MCP. One item appears there. It is named IONOS Cloud, its type is given as "Connector", and it carries the label "Runs on your computer". The connector therefore runs on the user's own computer.

The listing also has an "Add to Claude" link, which opens in a new tab. A person who wants to work with IONOS CLOUD infrastructure through this plugin would find that link on the same page as the description and the list of included items.